The chat window of a statistics tutoring site shows only the first piece of each reply, so students see a sentence of explanation and no sign of the calculation behind it. The site uses the code execution tool on the Claude API, which lets Claude run code in a sandboxed container, and the developer assumed that each answer was one string.

A response that uses code execution interleaves text and tool blocks, so the interface should go through every block and handle it by type. Blocks of type `text` hold Claude's explanation and belong in the chat as prose. Blocks of type `server_tool_use` show what Claude is doing and suit an activity panel next to the explanation. Code execution is a server-side tool, so the site executes nothing itself when it meets a `server_tool_use` block. Tool result blocks appear in the same response.